**Mandatory versus skippable fields in Claude's Ruby SDK**

*I come from Rails and I'd like to describe Claude's JSON reply as a class. Some fields must always be there and others can be missing. What's the base class, and how do I mark the difference?*

Inherit from `Anthropic::BaseModel`. In the Ruby SDK, a subclass of it defines the schema for structured outputs, the feature that makes Claude's response follow a shape you specify. Each field gets one line that starts with `required` or `optional`, followed by the field name as a symbol and then the type:

```ruby
class FamousNumber < Anthropic::BaseModel
  required :value, Float
  optional :reason, String
end
```

In this model, `value` is a mandatory `Float` and `reason` is an optional `String`. Richer types such as `Anthropic::ArrayOf[T]` go in the same type position.